**Which token counts should I graph to watch how close I am to a Claude API ramp limit?**

Use two graphs per model, because ramp limits, which cap how fast your organization's token usage on a model grows, count input tokens and output tokens separately. For the input graph, apply the same rule as the cache-aware input tokens per minute (ITPM) limit:

- `input_tokens`, the uncached tokens after the last cache breakpoint, count.
- `cache_creation_input_tokens`, the tokens written to the cache, count.
- `cache_read_input_tokens`, the tokens read from the cache, don't count.

Graphing total input would overstate your position whenever prompt caching serves many reads. Writing new content to the cache, on the other hand, does add to the input figure that the ramp limit tracks.